**FSIG excludes product-specific compliance guides**

The Financial Services Interest Group (FSIG) of the Model Context Protocol (MCP) community does not produce product-specific compliance guides. The term covers step-by-step configuration for an individual host application, cloud platform or institution. FSIG's charter puts such guides out of scope on the grounds that they are documentation for the product in question rather than protocol work.